**Q: How do I generate an action URL for a user profile in Go, and is there a call to list or delete them afterwards?**

The Anthropic Go SDK (anthropic-sdk-go) creates one with `client.UserProfiles.ActionURLs.New`. Give it a context, the user profile's ID as a string, and an `anthropic.UserProfileActionURLNewParams` value. It calls POST /v1/user_profiles/{user_profile_id}/action_urls and returns `*anthropic.UserProfileActionURL` along with an error. As for your second question, `New` is the only method on `client.UserProfiles.ActionURLs`, so you won't find a Get, List, Update or Delete method for action URLs there.

```go
// client is your SDK client, userProfileID is a string,
// params is an anthropic.UserProfileActionURLNewParams
actionURL, err := client.UserProfiles.ActionURLs.New(ctx, userProfileID, params)
if err != nil {
	return err
}
```